**A retry notice that keeps appearing in Claude Code**

Claude Code calls the Claude API for model responses and has automatic retries, which it can announce on screen while waiting for a response. How long the notice lasts decides how to read it: it is part of the retry behavior, but when it persists, network troubleshooting is the next step. The notice begins `Waiting for API response · will retry in`.